Symlinked skill folders are supported in Claude Code's enterprise, personal and project skill locations. The `<skill-name>` entry, such as `~/.claude/skills/<skill-name>`, can be a symbolic link to a directory elsewhere on disk. Claude Code follows the link and reads `SKILL.md`, the skill's instruction file, from the target. If several locations point at one target, the skill loads only once. Plugin skills are an exception and treat symlinks differently.